The Privacy.com plugin for Claude lets a user create new virtual cards of two kinds, Merchant-Locked and Single-Use. It also supports managing card settings in bulk, meaning that settings can be handled for many cards rather than only one. Both the creation of cards and the bulk management of their settings happen directly from Claude.